**Q: Okay, so say my name and some details about me got swept into Claude's training data from some public web page. Should I expect marketing emails, or my info being sold off to somebody?**

You shouldn't. Anthropic limits its use of personal data in training data to one purpose: helping its models learn about language and how to understand and respond to it.

Anthropic states that it does not use such personal data to contact people, to build profiles about them, or to try to sell or market anything to them. It also does not sell the information itself to any third party. That rules out both outcomes you're worried about, the marketing outreach and the resale of your details.